**Q: I've built plenty of exports, and this one pages through the entire Compliance API remote session list with no filters. Can I mark Claude Code cloud scheduled tasks as covered?**

No. An unfiltered crawl still misses them, because the list itself does not return most runs of Claude Code cloud scheduled tasks. There is one exception: a run that belongs to a project in the new projects experience can be returned. Seeing a few such runs in your export therefore doesn't mean you have the rest.

For scheduled work, what the list does return is cloud runs of Cowork scheduled tasks, including tasks created in the unified Claude experience. Record Claude Code cloud scheduled tasks as partially covered at best. The remote session endpoints are available only to Claude Enterprise organizations.